**Page size for listing federation issuers? Can I pull 500 at once?**

Not in one request. On the Claude API's List Federation Issuers endpoint (`GET /v1/organizations/federation_issuers`), the optional `limit` query parameter controls the number of results per page, and it accepts values from 1 to 100. If you omit it, the page size is 20.

For the largest page, request `?limit=100`. To collect more than 100 issuers, take the `next_page` cursor from each response and send it as the `page` parameter on the next call. The request needs an OAuth access token with the `org:admin` scope, and Admin API keys are not accepted.